**Q: I assumed policy-monitor in the claude-for-legal privacy-legal plugin watches for changes in the law. Is that what it's for?**

That isn't its job. `/privacy-legal:policy-monitor` looks for policy drift, the places where your privacy policy no longer matches what your team does in practice. It finds drift by looking across your saved privacy impact assessments (PIAs), data processing agreement (DPA) reviews and triage results. When it finds drift, it proposes edits to match reality.

```
/privacy-legal:policy-monitor
```

Comparing a new regulation with your policy belongs to a different command in the same Anthropic plugin, `/privacy-legal:reg-gap-analysis`.